The Orshot connector for Claude comes with ready-made utility templates, which are templates a user can start from instantly with no design needed. Orshot's listing names tweet screenshots, website captures, bar and comparison charts, app store screenshots, phone mockups and background removal. It ends that list with "and more", so the named items are examples and not the complete set of utility templates.